Connecting a Claude connector through an identity provider involves work outside Claude in two places. Following the setup guide, an admin configures Enterprise-managed auth for the connector inside the identity provider and enables managed auth in the connector's own admin settings. In Claude, the admin confirms the identity provider connection and checks it with "Run test." On Team and Enterprise plans, these tasks make up the Connect step of Managed authorization setup when the Identity source is IdP-managed.